An IT administrator at a logistics firm has approved a certain range of releases of the company's coding assistant. Some laptops run copies that are too old, and others have moved ahead of what she tested. She wants any copy outside that range to stop working until it is brought back in line.

Claude Code, Anthropic's agentic coding tool for the terminal, added two managed settings for this in version 2.1.163: `requiredMinimumVersion` and `requiredMaximumVersion`. Together they mark the lower and upper ends of the allowed range. If the installed version of Claude Code falls outside that range, Claude Code refuses to start and directs the user to an approved version. A developer on an outdated laptop is therefore stopped at launch and pointed to a release the administrator allows.